**Q: I'm new to purchasing. How does the Claude for Manufacturing plugin choose which suppliers to ask, and what happens if one of them just never replies?**

Candidates come from the plant's approved supplier list. The plugin's `supplier-quote-request` skill tells Claude to flag unapproved and single-source suppliers loudly, so that the buyer sees both before releasing the RFQ (request for quote) package.

Silence from a supplier does not end anything. The skill tracks responses against the due date and writes chase drafts, which are follow-up emails for the buyer to send. Its instruction is to "never close on silence," so a quiet supplier is chased rather than closed out.